# Decision guide: linking Claude Code to your code host and finding earlier sessions

Teams whose code review does not happen on github.com gained several options in Claude Code 2.1.118 and 2.1.119, both released April 23, 2026. Match your situation to an entry below.

**The PR badge in the footer opens github.com, but reviews happen in another tool.** Use the `prUrlTemplate` setting. Claude Code 2.1.119 added it so that the footer badge can point at a custom code-review URL.

**You want to give `--from-pr` a link that is not from github.com.** Upgrade to 2.1.119 or later. That release extended the flag to three more kinds of URL:

- GitLab merge requests
- Bitbucket pull requests
- GitHub Enterprise pull requests

**Shorthand references such as `owner/repo#N` link to the wrong site.** The fix is again the version. Before 2.1.119 these links in Claude Code's output always led to github.com, and that release switched them to the host of your git remote.

**You worked on this directory from a session that attached it with `/add-dir`, and now want that session back.** Reach for `--continue` or `--resume`. Version 2.1.118 taught both flags to find sessions that had added the current directory through `/add-dir`:

```bash
claude --resume
```

**You would rather not see the working directory when Claude Code starts.** Set the `CLAUDE_CODE_HIDE_CWD` environment variable, which came with 2.1.119 and removes the working directory from the startup logo.

Of these five cases, two call for configuration (`prUrlTemplate` and `CLAUDE_CODE_HIDE_CWD`). The other three are behavior changes that come with the release.